A university research lab's administrator, Chen, has a batch of workstations on which IT placed Claude Code managed settings last year. Nothing she saves in the Enterprise Admin Console has any effect there, either in the terminal or in VS Code.

She should check whether the managed settings on those computers name her organization. On a computer whose Claude Code managed settings don't name the organization, Claude Code in the terminal and in VS Code ignores that organization's console completely. The console's `hooks`, the commands it delivers to run on the developer's computer, therefore don't run.

Rewriting the hook JSON won't help, because the cause is on the workstation rather than on the console's **Claude Code** page. Chen needs to look at each computer's managed settings. Console hooks also require Claude Code 2.1.336 or later.